tiktok-wasted-spend is one of six skills in TikTok Ads Skills by PaidSync.ai, a Claude marketplace plugin. Its listing says it finds TikTok ad spend that is not paying back. Examples include ad groups and ads that have cost but no conversions, a cost per result far above target, and placements and audiences that only buy cheap views.